c2patool is an open-source command-line utility that can verify C2PA Content Credentials, the signed metadata manifests on supported media files that Claude produces in the code execution sandbox and that you download through the Files API on the Claude API. Any other C2PA-compatible tool can perform the same inspection. A credential is removed by re-encoding, format conversion, screenshots, and tools that strip metadata. Its absence therefore does not show that a file wasn't produced with Claude.